Nothing is broken in a language-learning flashcard generator: it moved to a current-generation Claude model months ago, its prompt is tuned, and the owner simply wants to shave the monthly bill. This is steady-state tuning, one of two cases where entering a Claude cost search from the bottom is defensible.

The procedure has two parts. First, sweep effort downward from the current setting, checking each level against the eval's quality floor. Second, always add one probe of the next model tier up at low effort. That single extra run is not optional, because a sweep confined to the current tier never tests whether a stronger model at low effort is both cheaper and better. The shortcut applies only when both conditions hold: a current-generation model and an already tuned prompt.